# Troubleshooting: a remote MCP server returns 401 or 403 in Claude Code

Claude Code marks a remote Model Context Protocol (MCP) server as needing authentication when it answers `401 Unauthorized` or `403 Forbidden`. What you see, and the fix, depend on the kind of server.

**Symptom: the server is flagged in `/mcp`.**
You haven't signed in to it yet. Either status code raises the flag, and you complete the OAuth flow from `/mcp`.

**Symptom: a failed connection, and no OAuth sign-in follows.**
The server rejected an `Authorization` header that you configured, while Claude Code was connecting. There is no OAuth fallback in this case. Work through your `headers` or `headersHelper` configuration:

- Confirm that the token is valid for the MCP endpoint.
- If the header comes from a `${VAR}` reference, check whether Claude Code reads that variable as empty. Credential variables such as `ANTHROPIC_AUTH_TOKEN` read as empty in a remote server's `url` and `headers`, so `Bearer ${ANTHROPIC_AUTH_TOKEN}` arrives with no credential.
- Remove the header to use the OAuth flow.

**Symptom: a claude.ai connector shows the session-token-rejected state.**
This `401` came from claude.ai rejecting your session token. The connector isn't flagged as needing authentication, because re-authorizing it can't fix your login.

**Symptom: a connector in a cloud session needs authorizing again.**
A connector delivered to a Claude Code cloud session runs on the authorization you granted in claude.ai. Reconnect it at claude.ai/customize/connectors.